# Planning review: indexing long equipment manuals with Voyage AI

**Background.** A maintenance assistant built on Claude retrieves passages from equipment manuals. The team splits each manual into chunks, meaning smaller passages, and adds the manual title and chapter to every chunk by hand so that its vector reflects where it came from. The plan under review replaces that step with a model from Voyage AI by MongoDB.

**Accepted: the model.** `voyage-context-4` is a contextualized chunk embedding model. It produces chunk-level vectors that capture the context of the full document, with no manual metadata augmentation. It is optimized for general-purpose and multilingual retrieval quality, and `voyage-context-3` is its previous generation. Both offer 1024 dimensions by default, or 256, 512, or 2048. The call is `contextualized_embed()`, not `embed()`.

**Corrected: the token budget.** The plan sends about 90,000 tokens per call and leaves `enable_auto_chunking` unset, citing the model's 120,000-token context length. That figure holds for `voyage-context-4` and `voyage-context-3` only when `enable_auto_chunking` is `true`. In any other case the tokens across all inputs, added together, can't exceed 32,000. The team must either set the option to `true` or keep each call's total within 32,000 tokens.

**Added: ordering the results.** The review suggests a reranker, which takes a query and a list of documents and returns the list ranked by relevance to that query. It is called with `rerank()`. The team picked `rerank-3`, the most accurate and the one recommended for most applications, over `rerank-3-lite`, which is optimized for latency and cost. Their respective predecessors are `rerank-2.5` and `rerank-2.5-lite`. Each reranker has a 32,000-token context length.